**Strange one: I added a couple of the `inferenceBedrockSso*` keys to our Claude Desktop on 3P config, never touched `inferenceCredentialKind`, and the app still connects with our old bearer token. No AWS sign-in page appears. What's going on?**

That is the expected result of a partial set. In-app AWS sign-in for Amazon Bedrock needs all four `inferenceBedrockSso*` keys, so it isn't enabled yet. When `inferenceCredentialKind` is not set, Claude Desktop on 3P uses whichever other credential the configuration provides, which in your case is the bearer token in `inferenceBedrockBearerToken`. If the configuration held no other credential, the app would report that no credential is configured. Supply the remaining keys to get the **Sign in with AWS** page.